A university's events office is winding down a pilot and wants its Slack workspace left with none of the custom Claude values the pilot stored. The developer expects a destroy to wipe them.

With Claude Tag in Terraform (beta, Claude Enterprise organizations only), destroying `anthropic_beta_claude_tag_slack_workspace` leaves the workspace's settings intact. Clearing takes a separate apply beforehand, with this argument in the resource:

```hcl
settings = {}
```

That apply clears `enabled`, `instructions`, `model`, `environment_id` and `guest_policy`, and the stored values can't be recovered. Destroy the resource afterward.

Two cautions apply. The apply can turn Claude on or off across the workspace: clearing a stored `enabled` of `false` turns Claude on unless the inherited value is `false`, and clearing a stored `true` turns it off if the inherited value is `false`. The apply also fails if the workspace stores a restricted runner pool.